# Handoff note: moving our Anthropic Terraform runs from laptops to federation

Sam, here is what changes when the pipeline replaces your login.

Your laptop runs use the active profile, which the Anthropic Terraform provider consults last. Just ahead of it come the federation environment variables, and ahead of those, in descending priority, `ANTHROPIC_API_KEY`, `ANTHROPIC_AUTH_TOKEN` and the profile in `ANTHROPIC_PROFILE`. A `profile`, `api_key` or `auth_token` in the provider block beats them all. The first match wins, so a leftover API key on the runner would be used instead of federation.

Keep `organization_id` in every provider block; the Claude API requires it, while cloud platforms take other arguments. If the runner's credentials come from another organization, you will see "refusing to plan or apply" before anything runs. Compare the value with `ant auth status` or the Organization settings page in the Claude Console.

The workspace is determined differently too. Your login acts where you chose at sign-in, or in the default workspace otherwise. A federation profile acts in its rule's workspace; for a rule spanning several or all workspaces, the `workspace_id` inside the profile file settles it.

The admin job is a special case because its only OAuth scope is `org:admin`. Such tokens are organization-level, just like Admin API keys, so leave `workspace_id` out of that block. Your admin-only login had no workspace tie at all. An admin-only federation token has one, even though you cannot pin it. Since that job manages organization webhooks, the token's workspace must be our default workspace.